**`CLAUDE_CODE_MESSAGING_TOKEN` and the auth line in Claude Code**

`CLAUDE_CODE_MESSAGING_TOKEN` is an environment variable that Claude Code exports with a token for the session's inbox socket, where cross-session messages arrive. A script posting to its own session's socket can open its connection with this line, putting the variable's value in place of `<token>`:

```json
{"type":"auth","token":"<token>"}
```

On macOS and Linux, WSL 2 included, the line is optional. Native Windows requires it: Claude Code closes a connection whose first line isn't a valid auth line and delivers nothing sent over it.